Whether a C# program wants Claude's reply all at once or as a stream, the request is described the same way: a token limit, a model and a list of messages. In the Anthropic C# SDK those values go into one parameters object:

```csharp
using Anthropic;
using Anthropic.Models.Messages;

AnthropicClient client = new();

MessageCreateParams parameters = new()
{
    Model = Model.ClaudeOpus5_6,
    MaxTokens = 1024,
    Messages = [new UserMessageParam { Content = "Hello, Claude" }],
};

var message = await client.Messages.Create(parameters);
```

Passing that same object to `client.Messages.CreateStreaming` would stream the reply. The shared type is `MessageCreateParams`.